**Where did the old Claude Science desktop app actually keep conversations? I assumed they were on Anthropic's servers like a web chat.**

The now-closed Claude Science desktop app kept member content locally, on each member's own computer. It wrote that content to its data directory, inside a subfolder for each organization named `orgs/<organization-id>/`. In that subfolder you'll find conversations, generated artifacts, delegation configurations and workspace files, stored as a local database plus ordinary files. Unless someone set a different location, the data directory is the app's default data folder: `~/.claude-science/` on macOS and Linux, or `%USERPROFILE%\.claude-science\` on Windows.